Suppose an application on the Claude API receives a response after 4 minutes of generation, waits 2 more minutes, and sends a follow-up with the same cached prefix. A 5-minute prompt cache entry has already expired by then, because only about 1 minute remained when the response arrived. The cause is how the cache TTL (time-to-live) is measured: the clock begins when the writing or reading request starts, so generation time counts against the entry.